**`order_by` on Get Plugin Usage**

`order_by` chooses the sort field on the Claude API endpoint `GET /v1/organizations/analytics/plugins`. It supports `plugin_name` (the default), `distinct_user_count`, `install_count` and `invocation_count`; an unsupported value returns 400. One restriction applies when the request also has `group_by[]` or a filter on `product`, `rbac_group_id` or `user_id`. In that case, sending `order_by=plugin_name`, or sending `order` without `order_by`, returns 400.

```
GET /v1/organizations/analytics/plugins?date=2026-03-02&order_by=install_count
```